**Where do the bars on the football field chart get their numbers in the initiating-coverage skill?**

They come from the valuation work done in Task 3. In Task 4 (Chart Generation) of the initiating-coverage skill, part of the equity-research plugin in Anthropic's anthropics/financial-services GitHub repository, the football field chart shows one low-to-high price range per valuation method. The example code keeps the method names in one list, the lows and highs in two parallel lists, and the current and target prices as single values:

```python
valuation_methods = ['DCF Analysis', 'Trading Comps\n(NTM)', 'Precedent\nTransactions']
valuation_low = [48, 45, 52]
valuation_high = [62, 57, 66]
current_price = 50
target_price = 55
```

All of these figures are sample data. Position links the lists, so in this sample the DCF Analysis range runs from 48 to 62.